**Detecting a prompt regression in Managed Agents**

To learn whether a new system prompt made a Managed Agents agent worse, keep the test data fixed and change only the agent version. The Claude Cookbook prompt versioning tutorial of April 7, 2026 did this with twenty labelled support tickets, five per team. Both prompts saw identical tickets, accuracy was tallied by team, and a lower correct count marked a regression. The tallying lives in a Python helper named `score`, called as `score(version=1)` and `score(version=agent.version)`.

```python
def score(version: int) -> dict:
    hits = defaultdict(lambda: [0, 0])
    for t in tickets:
        pred = triage(version, t)  # opens a session pinned to this version
        hits[t["team"]][1] += 1
        if pred.get("team") == t["team"]:
            hits[t["team"]][0] += 1
    return dict(hits)
```